**What exactly is registry.modelcontextprotocol.io, and is it stable enough to build on?**

That address, https://registry.modelcontextprotocol.io/, hosts the official MCP Registry. Its purpose is to be one central repository of Model Context Protocol (MCP) servers built by community members, so that AI applications can reach those servers easily.

On stability, keep in mind that the Registry is currently in preview. Breaking changes can happen before it reaches general availability, and so can data resets, so anything you build against it today may need adjusting later. When something goes wrong, report it on GitHub at https://github.com/modelcontextprotocol/registry/issues.